**Q: A colleague told me Claude can schedule Eulerian warehouse jobs as well as start them. True?**

A: Your colleague is right. The Eulerian Marketing Platform MCP, an integration on the Claude marketplace that connects Claude to a Eulerian Technologies account, covers Eulerian's Data Warehouse, abbreviated EDW. Its listing gives three actions: launch, schedule and monitor. Those actions apply to EDW jobs and to templated data exports. Claude can therefore start an EDW job, put a templated export on a schedule, and monitor either one afterward. As with the integration's other areas, such as analytics and attribution, access to the EDW is conversational.